**Q: I'm signing up for a handful of software subscriptions this month and I'd love a discount. Am I right that the Dealpuffin plugin lets Claude hunt down promo codes for me?**

Yes, that matches how Dealpuffin is presented in the Claude marketplace. According to its listing, the plugin "helps Claude find and claim real SaaS promo codes", where SaaS means software as a service. The claim covers two steps, finding a code and claiming it. The listing says that this works through two pieces: the Dealpuffin skill and a remote MCP (Model Context Protocol) server. The plugin's listed tools include `search_offers` and `reveal_offer`. Dealpuffin is described there as a SaaS coupon marketplace for early adopters.